A manufacturing company provisions AWS with an in-house tool and uses neither CloudFormation nor Terraform. Its engineer needs an exact specification for the Amazon S3 bucket, KMS key, and IAM roles that a Claude workspace will use.

Customer-owned storage in Enterprise Frontier Safeguards (beta), which keeps Sealed Safety Data in the company's own account, supports this route, and the CloudFormation template serves as the specification. In the **Create in AWS** step of the Claude Console's **Connect storage** dialog, she does the following:

1. Select **CloudFormation** and download the template.
2. Select **Your own tooling** and note the external ID and the role ARNs.
3. Copy every setting from the template into the in-house tool.
4. Replace each `${…}` placeholder with the company's value, using `aws` for the partition.

Faithful copying matters because **Test setup**, the dialog's check, compares parts of the setup against that template.